Facing a list of twelve fields for the company login, a new systems administrator at a publishing house wants to know which one she cannot skip and what kind of app registration it points to.

In Claude Desktop on 3P, those twelve fields are the child attributes of `inferenceIdpOidc`, the object (since version 2.7032.0) that defines the organization's OpenID Connect identity provider when `inferenceCredentialKind` is `external-idp`. Only `clientId` is marked required. It is a string holding the OAuth client ID of the desktop app registration at the identity provider, and that registration is a public client using PKCE.

She registers the desktop app as a public client and copies its client ID into `clientId`. She also tells the app where the provider is, by setting either `issuer` or the pair `authorizationUrl` and `tokenUrl`.